**Checking my understanding before I restructure our Electron client: in the Zoom plugin's Meeting SDK flow, audio, video and chat events get wired up only once we're in the meeting, and raw data is something we can skip?**

That matches the lifecycle recommended by the Zoom plugin for Claude in the anthropics/knowledge-work-plugins repository. Step four of its Electron Meeting SDK sequence is joining or starting the meeting. Step five then binds the meeting controllers and events, and it names five areas: audio, video, participants, chat and share. Raw data and advanced modules come next, as step six, and the plugin labels that step optional. An app that does not use them proceeds from the controller binding to the final step, leaving the meeting and releasing SDK resources.